**How to audit a Claude API codebase for preserved thinking edits**

Preserved thinking is a Claude API check that applies to Claude Fable 5.2, Claude Mythos 5.2, Claude Fable 5.1, Claude Mythos 5.1, Opus 5.5+, Sonnet 5.5+ and Claude Haiku 5.5. Each `thinking` block carries a `signature` recording the system prompt, tools and messages that came before it. If your application changes any of those in a later request, the reasoning after the edit is dropped or the request fails.

1. Optionally, start with the scan mode of the Python script `prefix_diff.py`:

```text
python3 shared/preserved-thinking-migration/prefix_diff.py --scan path/to/repo
```

It prints `file:line` leads, grouped by cause.

2. Read every lead. The patterns cover timestamps and environment reads inside prompt builders, slicing of the messages array, tool lists mutated after session start, an opening message rebuilt from state, and tool results trimmed after the fact. They also cover reminder tags stripped with a regex, thinking blocks filtered out, round trips through the app's own message model, media caps and URL re-signing.

3. Confirm each lead before reporting it. A lead is a regex match and nothing more. Evidence comes from the API's response or from the pair diff, which compares consecutive captured requests:

```text
python3 shared/preserved-thinking-migration/prefix_diff.py captures/conversation-0001.jsonl
```

4. Review the code by hand whatever the scan reported. An application can express an edit in words the patterns do not know, so an empty scan proves nothing about compliance. The manual review is the mandatory part, and it covers prompt assembly, tool declaration, history management, injection, modes, tools listed in the prompt, persistence and resume, thinking handling, and sessions.